# Briefing for estimators reviewing geometry-derived hours

**Subject:** rung 3 figures on the internal sheet produced by the `quote-build` skill in Anthropic's Claude for Manufacturing plugin.

**Why the labels exist.** The skill's reference file `hours-ladder.md` requires each machine hour to show where it came from. Its reasoning is that a bare "op 20: 9.5 min/pc" looks the same whether it came off a current routing or out of Fusion running library feeds, although the two warrant very different trust.

**What appears per operation.** Expect the rung, path and cutting-data basis, separate setup and run figures, a range, and variance against each other source that exists. The customer sees none of it, because the customer quote carries prices only.

**Where the geometry comes from.** Rung 3, third of four on the skill's ladder, depends on a geometry estimate in the form set by `shared/contracts/geometry-estimate.md`. Step 7 of the `rfq-to-quote` skill produces one, or the estimator types it. With no estimate there is no rung 3, and the sheet explains that the design step did not run and why.

**What qualifies.** Hours from the CAM path or the feature path reach rung 3 on two conditions:

- `approval.status` is `confirmed`, or it is `draft` and the estimator's explicit say-so in the current run is recorded.
- `cutting_data_basis` is `plant_library` or `estimator_entered`.

Hours built on `fusion_default` data are excluded, and so is an unconfirmed model lacking that say-so.

**Two labels to watch.** The text "15% — default threshold, not plant-set" means the Plant context's machining data has no `Variance flag threshold: <percent>` line, so the flag rests on the 15% default. An operation labelled assumed uses a value tagged `Basis: assumed` in the machine-class or cutting-data table; the skill applies it as the plant's number, recorded as a guess.